Running Claude Code through an API key, a gateway, Amazon Bedrock, or Google Cloud Vertex AI puts that usage beyond the reach of cost-code reporting by project. So does working in voice mode, Artifacts, Claude Design, Claude in Chrome, Claude for Office, Claude in Slack and Microsoft Teams, the Claude Console, or the Claude API. None of these is covered by project tags, in beta on Claude Enterprise plans. Claude Code on the web is covered only in projects on the new version of projects.